**Q: Oops. I switched off a skill on claude.ai and it disappeared from Claude Code. Can I get the folder back?**

Usually, if you act soon. Skills and plugins that the claude.ai sync removed, for example after you turned one off on claude.ai or stopped syncing, can be recovered from these directories:

```
~/.claude/skills/.trash/
~/.claude/plugins/.trash/
```

Claude Code deletes their contents once they are older than `cleanupPeriodDays`, which defaults to 30 days. Don't rely on the full period, because a folder can be deleted earlier in two cases: when it is over 7 days old and has three newer copies, or when `.trash/` holds more than 1,024 folders.